**Highlighted text that other tools can't see**

For years a systems programmer has highlighted text and let his terminal copy it automatically. Since he switched Claude Code to fullscreen rendering (a research preview), that habit has stopped working, and neither tmux copy mode nor Kitty hints notices what he drags over.

Mouse capture is the reason. When Claude Code captures mouse events, the terminal's native copy-on-select stops, and a click-and-drag selection exists inside Claude Code instead of in the terminal's selection buffer. It is the most common friction point of the mode, especially over SSH or inside tmux.

Claude Code does write the selection to the system clipboard. For a native selection he can hold his terminal's key while dragging (`Shift` in most terminals), or set `CLAUDE_CODE_DISABLE_MOUSE=1` to opt out of mouse capture.